**Q: I'm new to Claude Managed Agents. If I pick the self-hosted option, do I get the same languages and tools already installed that the cloud one has?**

You don't. In Claude Managed Agents (beta), the preinstalled runtimes and packages come with the cloud sandbox: Anthropic gives each session a fresh Linux container that already holds common languages, databases, and utilities.

A self-hosted sandbox has only what your worker provides. The worker is the program you run on your own machines to execute the agent's bash and file tool calls, so any runtime or package the agent needs has to be supplied on your side. For someone just starting out, a cloud environment is the recommended first choice, because there is nothing to host and common tools are ready to use.